Organization effort caps in Claude Code, which Claude Enterprise admins set for custom roles, apply per model rather than to a member as a whole. Changing to another model can therefore change which effort levels you can select. A member may hold several roles that grant the same model with different caps. In that case Claude Code applies the least restrictive of those caps.